Anthropic sources form one exception to `allowManagedPermissionRulesOnly` for plugin `allowed-tools` frontmatter in Claude Code v2.1.284 or later. Two sources qualify: built-in plugins, and an official marketplace registered from Anthropic's GitHub organization with no `ref` or `path` field. In cloud sessions, synced plugins that claude.ai marks as official qualify as well. The `allowed-tools` field lists the tools that a plugin's skills and commands pre-approve.